The 4 vCPU and 8 GiB recommendation for self-hosted Claude Managed Agents servers comes with a condition attached. It is meant for servers whose dynamic workflow runs often approach 128 workflow agents at once. That number is the per-server maximum when `scheduler.max_concurrent_turns` is at its default, and it is counted on top of the server's 128 other turns. Dynamic workflows are in beta and let an agent write a script that starts many agents. Deployments that use the Files API add 1 GiB of memory.